**Q: Is one beta flag enough for both Claude's progress notes and the expiring reminder messages? What should the Python call look like?**

**A:** You need two. `thinking-display-updates-2026-08-18` enables progress updates, which are `thinking` blocks that come back with text. `mid-conversation-system-clear-at-2026-08-21` goes with turn-scoped system messages, which hold until the next user message. Send both through the beta client, together with your tool definitions and conversation:

```python
client = anthropic.Anthropic()

response = client.beta.messages.create(
    model="claude-opus-5-6",
    max_tokens=16000,
    betas=[
        "thinking-display-updates-2026-08-18",
        "mid-conversation-system-clear-at-2026-08-21",
    ],
    tools=tools,
    messages=messages,
    thinking={"type": "adaptive", "display": "updates"},
)
```

The model and the `max_tokens` value here are the ones in Anthropic's example. Note that `thinking` carries both the `"adaptive"` type and the `"updates"` display setting.